Claude Mythos Preview (`claude-mythos-preview`) supports extended thinking, adaptive thinking, and effort on Claude Platform. Extended thinking is the thinking type `"enabled"` with a fixed `budget_tokens` value. Claude Opus 4.6 and Claude Sonnet 4.6 support the same three controls, but their per-model support for extended thinking is marked deprecated, and the entry for Claude Mythos Preview carries no such mark. Extended thinking as a feature is still deprecated overall.